Charting how long security sensor installs take in Claude's virtual machine (VM), data analyst Grace finds blank timings on many failures. She also wants to separate results decided outside the VM from the rest.

Two attributes of Claude Desktop's EDR (endpoint detection and response) install events answer this. `duration_ms` is how long the run took, in milliseconds. A failed event has it only when the failure kind, `edr_outcome_kind`, is `script_failed` or `unknown`, so blanks on other failure kinds are expected.

`guest_reported` is `false` for the kinds `switched_off` and `refused_host`, which Claude Desktop or its Windows VM service decides. It is `true` for every other result, including `unknown` when the VM never answered. Grace can split her chart on it, but she can't read `true` as evidence that the VM replied.